**Showing what an organization is called**

A script that prints what a Claude API key's organization is called needs the organization's name, which is a different value from its UUID. Sending the key to `GET /v1/organizations/me` returns an `OrganizationInfo` object, the Claude API's description of that organization. Inside it, the string to print is found in the `name` field, shown here holding `"Organization Name"`.

```json
{"id": "12345678-1234-5678-1234-567812345678", "name": "Organization Name", "type": "organization"}
```